A marketing analyst wants a panel that shows how a recorded Zoom product demo is configured, lets her change that configuration, and reports analytics on the recording. That spans four Cloud Recording endpoints. According to the granular scopes reference in the partner-built Zoom plugin of Anthropic's knowledge-work-plugins repository, their granular OAuth scopes (per-endpoint permission names) are:

```
cloud_recording:read:recording_settings
cloud_recording:update:recording_settings
cloud_recording:read:recording_analytics_details
cloud_recording:read:recording_analytics_summary
```

The first gets meeting recording settings and the second updates them, so reading and changing are listed separately. The last two get a meeting or webinar recording's analytics details and its analytics summary, again one scope per endpoint. All four are also listed with `:admin` and `:master` variants, such as `cloud_recording:update:recording_settings:master`. A panel that shows only the summary can leave out the details scope.